# How connect token replacement works in Claude Enterprise MCP tunnels

A Claude Enterprise MCP tunnel runs as a tunnel stack, and one part of that stack, the tunnel client, authenticates with a credential called the connect token. The client reads the token when it starts. Soon after that token expires, the client disconnects, so a replacement has to reach every install of the stack ahead of expiry.

Replacement follows a fixed order. Each install moves to the new token first, and an Owner revokes the old token afterward. The order matters because revocation disconnects any install that still uses the revoked token. If a team runs the same tunnel in two clusters and has switched only one, revoking at that point takes the second cluster offline. The old token therefore stays active for the whole switch.

New tokens come from an Owner, which here means someone with the Owner or Primary Owner role. In claude.ai, the Owner goes to **Organization settings > Tunnels** (https://claude.ai/admin-settings/tunnels), opens the tunnel's page, and creates a token under **Connect tokens**. No two tokens share a name, and putting the date in the name keeps each one distinct.

claude.ai displays the token value a single time. The Owner passes it to the person who operates the installs through the organization's secrets manager. That operator then writes down the new token's expiry date before switching any install, since the tunnel client will disconnect soon after that date unless the token is replaced again.